Each email in a result list from Anthropic's email-agent demo is meant to take two lines: a bullet with bold subject, sender address and `[email:...]` reference, then an italic sent date and time with a paperclip note reading "Has attachments". One sample entry looks like this:

```markdown
- **Invoice #2024-001** from billing@vendor.com [email:<f8e91234-a876-4321-b098-c3d2e1f09876@vendor.com>]
  *Sent: 2024-01-14 3:45 PM* | 📎 Has attachments
```

Above the bullets sits a count line, "Found 3 matching emails:". This layout is the sample output template in the demo's `CLAUDE.MD`, found in the anthropics/claude-agent-sdk-demos repository.